**What is etoro, and why does it turn up in Anthropic's customer stories?**

etoro is a multi-asset social trading and investing platform, and Anthropic published a customer case study about how it uses Claude. Millions of people across 75 countries use it. A single etoro account gives a customer access to four things: trading, investing, wealth management, and neo-banking. The case study, titled "etoro rebuilds its apps, agents, and brand with Claude," classifies etoro as a large company in financial services, places it in the EMEA region, and lists Claude Code as the product it uses. The platform is described as built to open up the global markets.